Each Monday, an analyst at a grocery chain gets the same requests from store managers: a sales number here, a chart there, always from current figures. She would like the managers to get these themselves by asking in ordinary words.

Her company's data is in ClickHouse Cloud, a fully managed analytical database, whose Claude Marketplace listing calls this capability Agentic Analytics. With ClickHouse Agents, which Claude powers, users ask questions in natural language and get answers, charts and artifacts from live data. Because the results come from live data, they fit the managers' need for current figures. The listing adds that users can ship agents their whole team can use, so the analyst can prepare an agent with ClickHouse Agents and make it available to the store managers on her team.